# True or false: claims about the daily Security posture check

Each claim concerns comparing a security information and event management (SIEM) store of Activity Feed activities with the Security posture endpoint of the Claude Compliance API.

**"The endpoint can show last week's results."** False. It keeps no history. The feed has a different weakness, late delivery, so each can hold a change the other misses. A once-a-day comparison exposes what the SIEM store lacks.

**"Every integration needs this check."** False. One that only reports current results can go without it.

**"One scope can cover both reads."** True. A Compliance Access Key that covers the organization can use `read:org_audit` for both. Otherwise it needs `read:compliance_org_data` for the endpoint and `read:compliance_activities` for the feed.

**"A call that keeps failing indicates that posture changed."** False. Pace calls and handle 429 responses; when retries are exhausted, the organization is simply not read on that run. Such a run leaves any pending Look into verdict untouched, neither counting toward its wait nor restarting it.

**"An unfamiliar `action` value should be compared like the others."** False. Only `attested`, `changed`, `renewed`, `cleared`, and `lapsed` enter the check. Anything else is left out, and each new value is flagged for review once.

**"A control missing from the response has passed."** False. When a stored activity names a control with no entry, report the control as not in the response, never as Passed (`passed`).

**"Some response entries are skipped."** True: those whose `status` is `descriptive`, `not_applicable`, or `not_evaluated`. A run showing `not_evaluated` does not count for that control.